An organization that runs critical infrastructure might assume it belongs in the Cyber Verification Program (CVP) tier built around offensive testing of such systems. Running the infrastructure is not enough by itself to qualify for that tier, which Anthropic calls Specialized Access. For most operators who want to use Claude for security work under CVP, the tier that fits is Defense Access.